A library's self-service bot on Claude Haiku 5.5 renews loans by calling a function whose arguments must match a schema, set with `strict: true`. The developer finds troubleshooting guidance on strict tool calls that are missing, cut off or don't match, and plans to implement every recommendation.

Most of that guidance describes only models later than Claude 5.5 and doesn't describe Claude Haiku 5.5. Two pieces do apply to Claude 5.5 and earlier models. The first is the advice to run tools only at the `tool_use` stop reason, so the bot checks `stop_reason` and renews a book only when the value is `tool_use`. The second is the strict tool use warning about when to run tool calls, which holds for all models.